Before routing customer requests to a Haiku model under Enterprise Frontier Safeguards (EFS), a company has both a platform and a version to confirm. Haiku is missing from the EFS lists on Claude Models on Google Cloud (Google managed) and Amazon Bedrock (bedrock-runtime). It does appear on the list shared by Claude Models on Google Cloud (Anthropic managed) and the Claude API, where EFS for customer traffic is in beta on the Messages API. The two versions named on that list are Claude Haiku 4.5 and Claude Haiku 5.5.